Changing direction partway through building an agent is easy, Jess Yan says, because Claude explains each of its integration steps as it does the build. Her own input at the start is small: a quick sketch of the bespoke agent she wants. Yan, the product manager for Claude Managed Agents, writes in "Product development in the agentic era" that she provides that sketch in Claude Code after loading the Managed Agents skill.